**How to add a tool to a Python tool-use loop for Claude on Vertex AI**

This procedure applies once the core tool-handling infrastructure exists, as in the Python code of the Claude Academy course on Claude with Google Cloud's Vertex AI. That code has a conversation function, `run_conversation`, which sends messages to Claude through a `chat` function, and a dispatcher, `run_tool`, which executes a tool by name. Each new tool then takes three steps.

1. **Register the schema.** A tool schema is the definition that Claude receives for a tool. Put it in the `tools` list inside `run_conversation`, alongside the schemas already there. All of them travel together in one list, and that list is how Claude learns which tools are available during the conversation.

```python
response = chat(messages, tools=[
    get_current_datetime_schema,
    add_duration_to_datetime_schema,
    set_reminder_schema
])
```

2. **Add a case to the dispatcher.** The new branch matches the tool's name, calls the corresponding function with the input unpacked as keyword arguments, and returns what the function returns.

```python
def run_tool(tool_name, tool_input):
    if tool_name == "get_current_datetime":
        return get_current_datetime(**tool_input)
    elif tool_name == "add_duration_to_datetime":
        return add_duration_to_datetime(**tool_input)
    elif tool_name == "set_reminder":
        return set_reminder(**tool_input)
```

3. **Write the function itself.** The branch needs a real Python function to call, such as `add_duration_to_datetime` or `set_reminder`.

Message passing, the formatting of tool results and the flow of the conversation are already handled by the infrastructure built earlier, and they work automatically for the added tool. An assistant that started with only `get_current_datetime` can therefore be extended, by repeating these three steps, into one that carries out several related tasks in sequence.